**Deleting a memory versus redacting a memory version**

What can be removed from a Claude Managed Agents (beta) memory store depends on the level. An individual memory can be deleted, as well as created, retrieved, updated and listed, but it cannot be archived. A version of a memory allows neither deletion nor archiving. Beyond listing and retrieving versions, the one remaining operation is redaction. The calls are `memories.delete` and `memory_versions.redact` under `client.beta.memory_stores` in Python and TypeScript.

```
client.beta.memory_stores.memories.delete           # Go: MemoryStores.Memories.Delete
client.beta.memory_stores.memory_versions.redact    # Go: MemoryStores.MemoryVersions.Redact
```